**Timing checks can't replace error handling for async results**

Tracking the seconds since the last request and skipping error handling while the conversation looks fresh is unsafe. On the Claude Messages API, a continue request carrying an async tool result may fail on a message thread (beta header `message-threads-2026-08-12`) that answered just before. Treat each late result as a request that might be rejected, keep your own copy of the conversation ready to replay, and watch for HTTP 404 with `error.details.error_code` set to `thread_not_found`.